**`chart_28_dcf_sensitivity_heatmap.png`**

`chart_28_dcf_sensitivity_heatmap.png` holds the discounted cash flow (DCF) sensitivity chart from Task 4 of the initiating-coverage skill, in the equity-research plugin of Anthropic's `anthropics/financial-services` repository. The code loads the price-per-share matrix into a pandas DataFrame. Rows, on the y-axis, are WACC (weighted average cost of capital) values, and columns, on the x-axis, are terminal growth rates. The figure is 8x6 and is titled "Figure 28 - DCF Sensitivity Analysis ($/share)".

```python
df = pd.DataFrame(dcf_sensitivity,
                  index=[f'{w}%' for w in wacc_values],
                  columns=[f'{g}%' for g in terminal_growth])

fig, ax = plt.subplots(figsize=(8, 6))
```